**Q: I run the LLM gateway for our company. A few developers using Claude Code in auto mode are getting "this session isn't eligible", and one saw "Auto mode can't check actions in this session". Is this an account problem?**

Look at your gateway before assuming so. Claude Code's auto mode has server-side checks, and messages such as `this session isn't eligible` or `Auto mode can't check actions in this session` are your cue, as the operator, to verify that those checks actually reach the affected sessions. Start a session through the gateway with `claude --permission-mode auto` on Claude Code v2.1.345 or later, and read the **Auto mode server** row in `/status` before the first prompt and again after Claude replies to a request to run a shell command. Those two values tell you where to dig next.